Every form in Aiko's event-planning app is defined with Zod. When she added Claude to suggest agenda items, she ended up keeping a second, hand-written JSON description of the same shape and running her own check on each reply.

The Anthropic TypeScript SDK removes both chores with `zodOutputFormat(zodObject)`. The helper creates a JSON schema output format from a Zod schema, and the response is then validated and parsed using Zod.

```ts
import { zodOutputFormat } from '@anthropic-ai/sdk/helpers/zod';
import Anthropic from '@anthropic-ai/sdk';
import { z } from 'zod/v4';

const client = new Anthropic();

const Agenda = z.object({ items: z.array(z.string()) });

const message = await client.messages.parse({
  model: 'claude-sonnet-5-6',
  max_tokens: 1024,
  messages: [{ role: 'user', content: 'Suggest agenda items for a team offsite.' }],
  output_config: { format: zodOutputFormat(Agenda) },
});
```

Aiko reads the result from `message.parsed_output?.items` and deletes her duplicate schema.